**`subagents.predefined_agents` and `advisor` as migration targets**

`subagents.predefined_agents` receives the entries of the old `agents` list when a Claude Managed Agents (beta) agent moves from `coordinator` to `multiagent_20261001`, and the entry forms stay the same. An advisor entry does not go there, because it becomes the `advisor` member.

```python
multiagent={
    "type": "multiagent_20261001",
    "subagents": {"type": "enabled",
                  "predefined_agents": [reviewer.id, {"type": "self"}],
                  "inline_agents": {"type": "disabled"}},
    "advisor": {"type": "enabled", "model": advisor_model},
    "workflows": {"type": "disabled"},
}
```

In this Python example `advisor_model` holds the advisor's model. If `workflows` is enabled instead, the same `agents.update()` also sends a `system` prompt line saying when to start a run.